**Can people export the table from my Claude Code artifact to a spreadsheet file?**

Yes. An artifact, the interactive page Claude Code publishes to claude.ai on Pro, Max, Ultra, Team, and Enterprise plans, can offer viewers a file that the page generates, such as a CSV export of a table or a PNG of a chart. They save it through a button or other control that uses the downloads capability claude.ai gives artifacts.

Name the control and the file format in your prompt:

```text
Add a button that downloads this table as a CSV file.
```

Claude declares the downloads capability as part of publishing. People outside your organization whose only access is a public link can't use the download control.